**Q: I saw something called Attentive in the Claude marketplace. What is it, exactly?**

Attentive is a plugin listed in the Claude marketplace, where its tagline reads "Attentive, inside the AI tools you already use." The plugin is built around the Attentive MCP server, which connects your Attentive account to Claude and to other AI assistants. Once that connection exists, the listing says, marketers can build, launch and analyze messaging programs by describing what they want in plain language. Its key features fall into six areas: campaigns, journeys, segments, email design, copy generation and reporting. The listing page has an "Add to Claude" link. Although the plugin appears in Claude's marketplace, the server is described as working with other AI assistants too.